**Q: I'm writing a handler for Claude API webhooks. Is there one fixed payload shape that I can model, or several?**

There are several. In the Claude API's beta webhooks, event data is typed as `BetaWebhookEventData`, a union: any given value is one of 51 distinct object types. Three of them are `BetaWebhookSessionCreatedEventData`, `BetaWebhookSessionPendingEventData` and `BetaWebhookSessionRunningEventData`, and 48 more complete the set. The other members cover resources such as agents, deployments, deployment runs, environments, vaults, vault credentials, memory stores, user profiles, external keys and External Storage. Fields differ between members. `vault.created` data has a `workspace_id`, for instance, while `external_key.failed` data does not. Model the payload as a union of 51 shapes instead of a single structure.